The deck-refresh skill in Anthropic's financial-services repository gives Claude a list of places where numbers hide in a presentation. Text boxes are the obvious one. The list continues with table cells, chart data labels and axis labels, and chart source data, meaning the numbers that drive the bars and not only the labels on them. It also covers footnotes, source lines and small print. Speaker notes are included on one condition: that the user cares about them.